# Worked Example: Allowing a Domain During an `srt` Run

A caller runs tests under Anthropic's Sandbox Runtime (`srt`) and wants to allow `api.github.com` partway through. It opens a pipe as fd 3 and passes the read end to `--control-fd`, the option that reads config updates during a run:

```bash
srt --control-fd 3 -- npm test
```

Later it writes this single line:

```json
{"network": {"allowedDomains": ["api.github.com"], "deniedDomains": []}, "filesystem": {"denyRead": [], "allowWrite": ["."], "denyWrite": []}}
```

**Why `filesystem` is included.** A line replaces the whole config and is validated against the same schema as the settings file, so both `network` and `filesystem` are required. Keys that the line omits go back to their defaults. In the source tree, the Zod validation schemas are in `src/sandbox/sandbox-schemas.ts`.

**When the domain opens.** The change applies on the next connection, on every platform, because the proxy consults the network lists per request. The same timing holds for `deniedDomains` (with `deniedDomainReasons`) and for `deniedResolvedAddresses`, whose check is rebuilt from the same line. `network.mitmProxy` and `network.tlsTerminate.excludeDomains` are also read per request. The network-filtering proxies are `http-proxy.ts` for HTTP/HTTPS and `socks-proxy.ts` for SOCKS5. They share `src/sandbox/` with `sandbox-manager.ts`, `sandbox-violation-store.ts` and the per-platform files `linux-sandbox-utils.ts`, `macos-sandbox-utils.ts` and `windows-sandbox-utils.ts`.

**If the caller also changed `credentials.sigv4`.** The result would depend on how the run began. The signing hook is installed only when `srt` starts with a `credentials` block. In that case the new policies apply on the next request, since the hook reads them per request instead of capturing them. A run started without the block has no hook to apply them.